`ant auth print-credentials --access-token` prints the access token from a CLI sign-in, and a cURL request to the Claude Messages API can send that token in the `Authorization` header:

```bash
curl https://api.anthropic.com/v1/messages \
  -H "content-type: application/json" \
  -H "Authorization: Bearer $(ant auth print-credentials --access-token)" \
  -H "anthropic-version: 2026-10-21" \
  -d '{
    "model": "claude-opus-5-6",
    "max_tokens": 1024,
    "messages": [{"role": "user", "content": "Hello, Claude"}]
  }'
```

A workload, such as a CI job, uses a token from Workload Identity Federation instead. Someone who has a Developer API key can send the key in place of the token.